A shortened prompt does not persist by itself between requests to the Claude Messages API. After the API summarizes older context under threshold compaction (the `compact_20260112` edit, in beta as `compact-2026-01-12`), later requests use the shorter prompt only when the client includes that summary in the messages it sends. The summary travels in the `compaction` block, so the block must go back. In Python, recording the entire response content as the assistant turn accomplishes this in one line:

```python
messages.append({"role": "assistant", "content": response.content})
```